The Default Attack Surface Reduction stage of the Claude Security plugin's attack-surface-analysis skill tells Claude to stop before contacting upstream, filing a report or publishing anything externally, because the user does those things. Two items on the stage's "Done when" checklist back this up: "No network access occurred" and "Nothing was published, reported or sent to anyone on the user's behalf."